Sending Claude requests one at a time through the Messages API is the fallback when batching is blocked or limited in a workspace with customer-owned storage. Whether the Batch API is available there depends on the organization, and for some it is unavailable entirely. The individual-request route works either way under this partial batch support, which applies to workspaces on Enterprise Frontier Safeguards (EFS), Anthropic's beta Zero Data Retention offering.